A novelist's writing assistant has held a very long conversation with Claude about a manuscript. The developer behind the assistant asks the API to condense the history into a summary, and the call fails with a 529 status. He wants to know whether he built the request wrongly.

Summarizing a conversation this way is called compaction in the Claude Messages API. The error code here is `compaction_unavailable`, with HTTP status 529, and it means that the compaction could not be completed for a transient server reason.

Because the cause is temporary and lies on the server, the instruction is simply to retry the request. That sets it apart from compaction errors with HTTP status 400, such as `compaction_block_misplaced` or `compaction_signature_invalid`, which describe a problem in what was sent.